**Review comments on a draft summary of the cookies on Anthropic's websites**

> *Draft:* "YouTube cookies are marketing cookies on claude.ai."

Both parts need fixing. Anthropic classes them as necessary cookies, which cannot be refused, and their domains are anthropic.com and claude.com. `YSC` is session-only. `__Secure-ROLLOUT_TOKEN`, `__Secure-YNID`, `VISITOR_INFO1_LIVE` and `VISITOR_PRIVACY_METADATA` run for 6 months, and `__Secure-YEC` and `__Secure-YENID` for 13.

> *Draft:* "Analytics cookies all come from outside companies."

`ajs_anonymous_id` and `ajs_user_id` are Anthropic's own, with a 1-year life on anthropic.com and claude.ai. The third parties are Google, with various Google Analytics cookies, and LinkedIn on those same two domains: `ln_or` (1 day), `oribili_user_guid` (1 year), and the conversion tracking pair `li_giant` (7 days) and `oribi_cookie_test` (session).

> *Draft:* "Preference cookies are optional and short-lived."

Anthropic's first-party preference cookies are necessary, and each lasts 1 year. `user-sidebar-visible-on-load` is on claude.ai only, `lastActiveOrg` and `console-sidebar-expanded` add anthropic.com, and `CH-prefers-color-scheme` also reaches console.anthropic.com.

> *Draft:* "Twitter's and Microsoft's targeted marketing cookies sit on Anthropic's domains."

Twitter's do not. `guest_id`, `guest_id_ads`, `guest_id_marketing` and `personalization_id` are on twitter.com for 348 days, and `muc` and `muc_ads` are on t.co for 400 days. Microsoft's are split: `MUID` is on bing.com for 390 days, while claude.ai and claude.com carry `_uetsid` (1 day), `_uetmsclkid` (90 days) and `_uetvid` (390 days).